A user who saved an effort level long ago and then found Claude Opus 5.5 running at its default effort was seeing intended behavior in Claude Code 2.1.280. As of that release, newly released models such as Opus 5.5 ignored any level saved before effort became a per-model choice. The default holds until the user chooses a level, and the command that sets effort is `/effort`.